For practice in writing an eval first and then changing an agent in response to what the eval shows, Anthropic published a hands-on exercise built around slide decks. The agent under test is a Claude Managed Agent that produces decks, and participants construct its eval and iterate against it. That exercise is called Eval-Driven Agent Development. It is one of the Code with Claude workshops, run by Anthropic, whose materials live in the anthropics/cwc-workshops repository on GitHub. Anyone using it should know that it is unmaintained and closed to contributions.